A podcast-production app delegates show-notes writing to a subagent in a Claude Managed Agents multiagent session. The coordinator's replies appear gradually on screen, but the show-notes pane never shows text in progress, even though the developer asked for incremental text on the session stream.

Live previews, the incremental `event_start` and `event_delta` events, are scoped to a thread. A connection previews only the thread that it reads. The session-level stream covers the primary thread, and a child thread's previews are never cross-posted there.

To watch the subagent write, the app finds its thread with `GET /v1/sessions/{sid}/threads` and opens that thread's stream with its own opt-in:

```
GET /v1/sessions/{sid}/threads/{tid}/stream?event_deltas[]=agent.message
```

The two panes now use two connections, and each connection gets its own accumulator instance, the buffer that joins the fragments into running text.